**Beginner here. If a Claude stream errors out, what's the very first thing my code should have done?**

It should have kept everything that arrived successfully before the error, because recovery is built from that content. With the Python SDK you can collect text as it streams:

```python
client = anthropic.Anthropic()
received = []

with client.messages.stream(
    max_tokens=1024,
    messages=[{"role": "user", "content": "Explain how tides work."}],
    model="claude-opus-5-6",
) as stream:
    for text in stream.text_stream:
        received.append(text)
```

After a failure, you send a continuation request (on Claude 4.6 and later, a user message with the saved text and an instruction to continue), and the rest streams from the point of interruption. This works for text only: `tool_use` and `thinking` blocks cannot be partially recovered. Streams with structured outputs or strict tools get discarded and re-sent instead.